The bufo character pack in Anthropic's claude-desktop-buddy repository uses GIFs taken from the community bufo emoji set, which is hosted at bufo.zone (https://bufo.zone). Although the repository has an MIT license, these GIFs are not covered by it. The pack's README directs readers to the repository's top-level `LICENSE` file on this point.